Did a request actually go through the workspace you intended? When separating zero data retention (ZDR) traffic on the Claude API, you can answer that with a single request per workspace, using a model without a data retention requirement if ZDR access hasn't been turned on yet. Compare the workspace's ID with the value that comes back in the response header named `anthropic-workspace-id`.